**New to Claude Code here. I took a screenshot and it's on my clipboard. How do I get it into my prompt? I'm on WSL.**

On WSL, Claude Code binds both `Ctrl+V` and `Alt+V` for pasting an image from the clipboard. If your terminal intercepts `Ctrl+V`, use `Alt+V`. The full set of paste keys is `Ctrl+V`, `Cmd+V` in iTerm2, and `Alt+V` on Windows and WSL.

After the paste, a chip of the form `[Image #N]` appears at the cursor. It lets you refer to the image by its position in your prompt, so you can place the cursor in the sentence that discusses the screenshot and paste it there.